**I added the Claude Code folder to my Windows PATH and opened a new terminal tab in my editor. That should pick it up, right? `claude` still isn't found.**

A new tab isn't enough. A terminal inside an editor takes its PATH from the editor, so quit the editor and reopen it. This holds for both PowerShell and CMD.

The other possible cause is that the change wasn't saved. In PowerShell, print your User PATH and look for `.local\bin`:

```powershell
[Environment]::GetEnvironmentVariable('PATH', 'User')
```

If `.local\bin` is missing, run the two PATH commands again:

```powershell
$currentPath = [Environment]::GetEnvironmentVariable('PATH', 'User')
[Environment]::SetEnvironmentVariable('PATH', ("$currentPath;$env:USERPROFILE\.local\bin" -replace ';+', ';').TrimStart(';'), 'User')
```

Then restart the terminal and run `claude --version`.